Premium/discount analysis, in the trading comps guidance of the initiating-coverage skill's valuation reference (equity-research plugin, Anthropic's anthropics/financial-services repository), moves a valuation multiple up or down based on five factors. Higher growth justifies a higher multiple, and so do higher margins. Larger companies typically trade at a premium because of liquidity. Market leaders earn a premium as well. Geography is the fifth factor, meaning whether a company is in developed or emerging markets.